**Design note: why MCP transports and message patterns evolve separately**

The Model Context Protocol (MCP) specification, revision 2026-07-28, keeps two layers apart. Message patterns describe how a client and server compose JSON-RPC requests, responses, and notifications into interactions. Transports move those messages between the two parties.

*What a transport decides.* Framing and delivery of messages are the only points on which transports differ. A transport does not select a subset of interactions to support, because every transport carries all of the core patterns. A multi round-trip exchange or a `subscriptions/listen` stream is available whichever transport a client and server use.

*What patterns decide.* All core protocol features are built from the patterns. A core feature's message flow is thus described at the pattern layer, in terms that hold across transports.

*What happens when the protocol grows.* A revision that adds a pattern defines it on the specification's message patterns overview page. Transports carry the new pattern without changes. The reason lies in how patterns are expressed: entirely in terms of requests, responses, and notifications. A transport that already frames and delivers those three message kinds has what a new pattern uses.

*Consequences for implementers.* Someone writing a transport works on framing and delivering JSON-RPC messages and has to carry every core pattern. Someone writing a client or server who wants to know whether a later revision introduced a new kind of interaction looks at that revision's message patterns overview page.